`user-profiles-2026-09-04` is a user profiles beta value for the Claude API's `anthropic-beta` header. With this beta, or any earlier user profiles beta, responses omit both `enforcement_status` and `enforcement_actions`, the fields that report restrictions and bans. The `enforcement_status[]` filter for listing user profiles also returns a `400`. Remove that beta from the header to fix both problems, and keep any other betas you send.